A picture and the question about it travel to Claude inside one user turn of a Messages API request, each as a separate content block. The question goes in a `text` block. The picture goes in a block whose `type` is `"image"`, and a nested `source` object declares how the picture is delivered: encoded data (`"base64"`), a web address (`"url"`) or a Files API upload (`"file"`). Requests made through Amazon Bedrock or Claude Models on Google Cloud (Google managed) must use encoded data. In Python, with `png_data` holding a base64 string:

```python
content = [
    {
        "type": "image",
        "source": {"type": "base64", "media_type": "image/png", "data": png_data},
    },
    {"type": "text", "text": "Which color dominates this picture?"},
]
messages = [{"role": "user", "content": content}]
```